Which `Cd` permission rule to write in Claude Code depends on how deep the `/cd` command's target may sit. For directories one level below `~/code`, such as `~/code/app`, leaving out both `~/code` and deeper paths like `~/code/app/src`, use `Cd(~/code/*)`. For `~/code` together with everything beneath it, use `Cd(~/code/**)`. For each `node_modules` directory under the current directory at whatever depth, without subdirectories such as `node_modules/pkg`, use `Cd(**/node_modules)`.